**Our editor asks "Delete this item?" with `confirm()`. Since we embedded it in an MCP App in Claude, nothing ever gets deleted. The export link seems dead too. Are these related?**

Both come from the sandbox. A website embedded in an MCP App inherits the sandbox of the view (the rendered instance of the app's UI) that surrounds its `<iframe>`. Inside it, `confirm()` returns `false`, so your code acts as though the user declined. The calls `alert()`, `prompt()` and `print()` have no effect at all. Build your dialogs into the page itself instead of using the browser's versions.

The export link fails under the same sandbox: in an embedded site, a link to a file doesn't download the file.